`createServer()` is the function that builds the server in the mcp-builder skill's Node/TypeScript SDK v2 guide. Its quality checklist says the function should return a new `McpServer` on every call, with everything registered inside it, while shared clients live at module scope. The guide's sample follows this shape, shortened here:

```typescript
function createServer(): McpServer {
  const server = new McpServer({ name: "example-mcp-server", version: "1.0.0" });
  // server.registerTool(...) goes here
  return server;
}

serveStdio(createServer);
```